When a plugin version doesn't pass the checks of Anthropic's directory, the first thing to find out is whether the whole submission was rejected. Either a reviewer's decision or a failed security scan can reject it, but the scan does so only for a plugin that has never been published. In the developer portal at claude.ai/directory/manage, a rejected submission states that the version was not approved. The other sign is on the plugin's **Review** tab, which shows **Resubmit for review** for rejected submissions and for no others.